Two releases of the Anthropic TypeScript SDK in October and November 2026 are the ones to check for three model names. The release of 2026-11-09, version 1.7.0, introduced `claude-mythos-5-2` and `claude-fable-5-2`. The earlier release of 2026-10-07, version 0.132.0, typed the computer and browser toolset tool calls and introduced `claude-haiku-5-5` alongside them.